Gaps in an enforced Claude Approvals policy cause trouble in three ways. An uncovered file can go without requirements. A file whose covering rules all have a false `if` condition can fail the check with a "No rule applies" title. A file moved between covered and uncovered paths stops Approvals from running. One habit prevents all three: in the root policy file, cover every path with rules that have no `if` key. The starter policy does it in its first rule, where `paths: ["**"]` matches every file.